**Example: a billing system in a private finance channel**

A billing system connected to a private finance channel illustrates a members-only tool in Claude Tag. With that connection in place, the finance channel's members can have Claude use the billing system, and no one else can. Claude works in the billing system through an account created for it, so it can do only what that account is permitted to do. The account's access is kept to the least that the finance work needs.